**Q: Repo for the MCP Progressive Disclosure WG?**

It is `modelcontextprotocol/progressive-disclosure-wg` on GitHub, at https://github.com/modelcontextprotocol/progressive-disclosure-wg. The repository is the incubation space for the Progressive Disclosure Working Group, the Model Context Protocol (MCP) community group exploring how primitives (Tools, Resources, Prompts, Tasks) might be organized beyond flat lists. It houses experimental extensions for different organization approaches, and the group prefers that discussion take place in the repository's GitHub Discussions rather than in prolonged Discord threads. Notes from the group's synchronous calls are uploaded to GitHub Discussions as well.